**Out of budget just as the workflow wrapped up**

*Our Claude Managed Agents (beta) session paused at its budget, and then the dynamic workflow run ended anyway. I thought the agent always responds to a finished run, so where's its reply?*

The reply is on hold. Normally the server sends the agent an ending notice after `workflow_run.status_ended`, and the agent takes a turn on it. When the run ends while the session is paused at its budget, that turn happens only after you raise or remove the budget.

A loop that just waits for an `end_turn` idle will sit there, so your own code has to react to the idle with `stop_reason` `budget_reached`. Once the budget is raised or removed, wait for `end_turn` with no run open.